**`file.upload` span**

`file.upload` is an Office agents span type, of SpanKind CLIENT, that is emitted once per individual file upload. Its parent is the `agent.query` span, the root span for a user turn. It appears in a custom OpenTelemetry collector's traces only when users sign in with a Claude.ai account. File upload isn't available on direct-provider deployments, meaning Amazon Bedrock, Google Vertex AI or a gateway, so those deployments produce no `file.upload` spans.